**Code review: reminder logic for the advisor tool (Python SDK)**

The change under review adds a nudge, a reminder to call the advisor, to an agent loop on the Claude Messages API. The loop uses the beta advisor tool, through which the executor model (`claude-haiku-5-5`) consults a stronger advisor model. `NUDGE_TEXT` holds the reminder and `NUDGE_TURN` is the assistant turn it precedes.

```python
advisor_called = any(
    block.type == "tool_use" and block.name == "advisor"
    for block in response.content
)
if response.stop_reason in ("pause_turn", "max_tokens"):
    continue
```

**Comment 1: detection.** Advisor calls arrive as `server_tool_use` blocks, so this test never matches. It also overwrites the flag on every turn and forgets earlier calls. Use:

```python
advisor_called = advisor_called or any(
    block.type == "server_tool_use" and block.name == "advisor"
    for block in response.content
)
```

**Comment 2: truncation.** Continuing on `max_tokens` leaves the unfinished assistant turn as the last message, which amounts to a prefill. Claude 4.6 and later models reject that. Discard the turn and retry with more `max_tokens`. If the turn includes no `tool_use` block, keeping it and following with a new user message also works.

**Comment 3: placement.** The description proposes adding the reminder as a block beside the tool results. Please give it its own message afterward:

```python
messages.append({"role": "user", "content": results})
if turn == NUDGE_TURN - 1 and not advisor_called:
    messages.append({"role": "user", "content": NUDGE_TEXT})
```

Two user messages in a row are valid. Anthropic saw equivalent behavior from both shapes on Claude Haiku 4.5 and Sonnet executors, and this one marks the reminder off from tool output.

**Comment 4: system prompt.** Check it before merging. If it says something like "reserve the advisor for genuine uncertainty", drop the nudge, as the instructions would conflict.